**I've never built an agent before. Where do I start with the Claude Agent SDK, and what will I actually end up with?**

Start with the Agent SDK Quickstart in the Claude Code docs. It has you install the SDK, set your API key, and build a first agent that finds and fixes bugs in existing code. An agent here means an application that plans its own steps and calls tools to read files, run commands, or edit code. The SDK is programmable in Python and TypeScript.

Plan on API key authentication, which the Quickstart describes. Unless previously approved, Anthropic does not allow third-party developers to offer claude.ai login or rate limits for their products, including agents built on the Agent SDK.